**Stopping a Claude account sign-in from issuing new tokens in Office**

To stop a Claude account sign-in in an Office task pane from obtaining further access tokens, a user signs out of Claude for M365. The add-in then asks Anthropic to revoke that pane's sign-in, whether it is an ordinary Claude account sign-in or one to an organization managing the add-in through the Enterprise Admin Console. Two limits apply. A failed revocation request is never retried, because the add-in sends it only once. A separate Claude sign-in that lives in another Office app with storage of its own also stays unrevoked.